**At what stage does a bad async tool request fail?**

It fails up front. When a request breaks the rules for async tools, for example by holding a running result while `tools` lacks the wait tool, the Claude Messages API turns it away without invoking the model. The response has status 400 and the error type `invalid_request_error`. Apps that use a message thread should handle one more case: sending a tool result on the thread can also produce status 404, with the error `thread_not_found`.